**The Claude Tag Gong form already has api.gong.io filled in under Allowed websites, so I figured I could leave that field alone. Right?**

Not quite. `api.gong.io` is the preset, but Gong gives every company its own API base URL, for example `us-46459.api.gong.io`. Look yours up in Gong under **Company Settings > Ecosystem > API** and copy it. Back in the Claude Tag connect form for Gong, switch to the **Advanced** tab and enter that URL under **Allowed websites**. The example address belongs to no one in particular, so use the exact value your Gong account shows.